**Is switching off my KMS key an instant cutoff for Claude data?**

*My runbook says "disable key, access ends immediately." A teammate thinks there's a lag. Who's right?*

Your teammate is closer, so update the runbook. With customer-managed encryption keys (CMEK), Anthropic encrypts certain data at rest using a key you hold in AWS KMS, Google Cloud KMS, or Azure Key Vault. After you disable that key, Anthropic loses the ability to decrypt the protected data within about an hour. Plan around that window, and treat the figure as approximate.

The cutoff applies to the data your key protects, which is data written after the key took effect. Deleting the key is a different action: Anthropic can't recover data protected by a deleted key.